The lesson on researching with AI is part of AI Fluency for Small Businesses, a Claude Academy course. It builds two abilities in small business owners. The first is using Description skills, meaning clear communication of a goal to the model, to write prompts that direct AI to gather and synthesize information relevant to the business. The second is using Discernment skills, meaning critical judgment of what the model returns, to check AI-generated research for accuracy, relevance and appropriateness before acting on it.